Nothing arrives in the bucket, yet AWS raised no complaint when it was set up. A game studio uses a dialogue-writing tool that calls Claude on Amazon Bedrock, and the studio created its storage for retained conversations by copying the settings of an archive bucket.

Two settings cause exactly this symptom with Enterprise Frontier Safeguards (EFS), the arrangement that keeps retained prompts and responses in a bucket held by the platform or by its end customer. The S3 bucket must have neither of them:

- an Object Lock default retention
- a bucket policy that denies uploads without an encryption header

AWS accepts a bucket with either setting, but deliveries to it fail, so acceptance is no evidence that the bucket works. The studio should check the copied configuration for both. The rule is the same when the tool's vendor holds the bucket.